An animal shelter generates adoption profiles one pet at a time: a long, fixed writing guide, then a message with that animal's notes. The developer added the single top-level setting for reusing prompt text and sees new writes on each call but no reads.

That setting is automatic caching in the Claude Messages API, which puts its breakpoint on the last cacheable block. Here the last block is the pet's notes, different in every request, so the prefix hash never matches. When a static prefix is followed by a block that always changes, an explicit `cache_control` breakpoint on the last unchanging block is the right choice, and every subsequent request reads the cached prefix. In the Python SDK:

```python
client = anthropic.Anthropic()

response = client.messages.create(
    model="claude-opus-5-6",
    max_tokens=1024,
    system=[
        {"type": "text", "text": writing_guide, "cache_control": {"type": "ephemeral"}},
    ],
    messages=[{"role": "user", "content": pet_notes}],
)
```

Automatic caching is best for growing multi-turn conversations.